Kwame maintains the booking system of a dental clinic chain. His assistant prototype can chat, but when a patient asks about free slots he pastes the calendar into the prompt by hand. He wants Claude to work with his own functions instead.

The place to learn this is "Tool use with Claude", a section of the Claude Academy course "Building with the Claude API" at academy.claude.com. After Introducing tool use and a Project overview, its lessons are Tool functions, Tool schemas, Handling message blocks, Sending tool results, Multi-turn conversations with tools, Implementing multiple turns, Using multiple tools, Fine grained tool calling, The text edit tool and The web search tool.

Kwame can follow the early lessons on functions, schemas, message blocks and results first, then move on to multi-turn conversations and several tools. A quiz on tool use with Claude ends the section.